Text, tool calls, tool results and cache markers each have a Java type when a non-beta request goes to the Claude API, and one import prefix is enough for all of them. Text maps to `TextBlockParam`, a tool call to `ToolUseBlockParam`, a tool result to `ToolResultBlockParam`, and a cache marker to `CacheControlEphemeral`. `ContentBlockParam` completes the group. The Claude API Java SDK places every one of these in `com.anthropic.models.messages`.

```java
import com.anthropic.models.messages.ToolUseBlockParam;
import com.anthropic.models.messages.ToolResultBlockParam;
```